An agricultural analytics company runs Claude on Google Cloud's Agent Platform. Its cloud engineer has created a storage bucket and an encryption key, and wants to tell Anthropic's safeguards feature programmatically to use them for one project.

The data controls API, added in beta on November 24, 2026, does this. It sets the Cloud Storage buckets and Cloud KMS keys that Enterprise Frontier Safeguards (EFS) uses for a project on that platform. EFS, also in beta, is Zero Data Retention for eligible organizations using Claude's most capable models, and it places encrypted copies of prompts and responses in a bucket in the customer's cloud account.

One dependency affects the rollout schedule: Anthropic has to approve the setting of a key or a bucket. The engineer should treat that approval as a step in the plan.